A regional sales manager needs slides for tomorrow's meeting and is searching Claude for a command that switches it into presentation mode. No command is needed. Anthropic provides built-in skills (packages of specialized knowledge and workflows) to all Claude users, and Claude determines from the request when each one is needed.

The built-in skills include enhanced Excel spreadsheet creation and manipulation, professional Word document creation, PowerPoint presentation generation, and PDF creation and processing.

The condition is that Code execution and file creation is turned on. With it enabled, the manager types "Create a PowerPoint presentation about Q3 results," and Claude uses the PowerPoint skill automatically. She doesn't have to name or invoke the skill.